A hotel chain applied to Anthropic through a link from the vendor of its Claude-based staff scheduling assistant. The decision email has arrived, and the systems administrator opens the application's page expecting a button to continue. She needs to know what the wording on the screen means.

For Enterprise Frontier Safeguards (EFS, in beta), the page in the Verification Portal, Anthropic's site for program applications, can show an approved company either of these states, among others:

| The page shows | Meaning and next step |
| --- | --- |
| **Approved**, with **Finish setup** | The company can go on and finish setup. |
| **Setup isn't open for this organization yet** | The company is approved, but this organization can't accept the terms. Click **Contact support**. |

The second message is not a rejection. If the administrator sees it, the approval stands, and her next action is the **Contact support** button.